"$0.00" appears on line after line of the log for a food truck's menu-caption generator. The developer rounds each predicted cost to two decimals like any shop price, but the prompts are so small that the figure vanishes.

Four decimal places suit a Claude API input cost estimate better. The estimate starts from token counting, where `client.messages.countTokens` in the TypeScript SDK reports `input_tokens` before the request is made, and `toFixed(4)` formats it:

```typescript
const countResponse = await client.messages.countTokens({
  model: "claude-opus-5-6",
  messages: messages,
  system: system,
});

const estimatedInputCost = countResponse.input_tokens * 0.000004; // $4/1M tokens
console.log(`Estimated input cost: $${estimatedInputCost.toFixed(4)}`);
```

The first `$` in the template literal prints a dollar sign, and the second opens the placeholder. At the `claude-opus-5-6` rate of $4 per 1M input tokens, a 900-token prompt logs as `Estimated input cost: $0.0036`. That figure estimates input cost only.